**How an Anthropic support conversation works**

A support request for a Claude or Console account starts in the support messenger with Fin, Anthropic's AI support bot. Chatting with Fin has no effect on Claude usage limits or on spend limits. A Pro subscriber near a usage limit, or a Console Admin watching a spend limit, can describe a problem to Fin without using up either one.

For users with access to human support (Pro, Max and Ultra subscribers, Team and Enterprise plan owners, and Console Admins), Fin passes the inquiry to the Product Support team when it needs more investigation. From then on the exchange is asynchronous. A specialist looks into the issue and answers in the same conversation, on a timeline that depends on the plan and the severity of the problem.

The conversation is a single thread with two entry points, the messenger and email. A message sent through either one continues the same conversation. This matters most when an answer seems late. Replying in the existing thread, by messenger or by email, returns the conversation to the queue and preserves its full history.

Starting a new request for the same issue behaves differently. It produces a duplicate, the duplicate has to be triaged again, and the answer usually takes longer as a result. Anthropic therefore asks for one conversation per issue. A user who has heard nothing back should follow up where the issue was first reported and should not file it a second time.